**Q: I rolled out `isDesktopExtensionEnabled` = `false`. How can I tell it actually applied?**

Test the device key on a managed computer. Quit Claude Desktop and open it again. Then, in a browser on that same computer, open the **Extensions** page in **Settings** at https://claude.ai/desktop/settings/desktop/extensions. Claude Desktop shows "Extensions are disabled on this device".

This check proves nothing if your organization uses **Block all desktop extensions**, the beta control on Enterprise plans that needs Claude Desktop 4.29.0 or later. With that block on, the same message appears whether or not the key is installed. In that case, generate a diagnostic report instead of relying on the message.